**What does the Small Business plugin hook up for non-financial headaches like follow-ups, hiring or an overloaded calendar?**

Four rows of the connector priority matrix in the `smb-onboard` checklist, from Anthropic's Small Business plugin, cover these. Each row names two tool categories in order and a prove-value recipe, the first real run. Customer follow-up links a CRM and then mail, with `lead-triage`, the growth quick-win that ranks who to call back first. Hiring or job posts links mail and then calendar, with `job-post-builder`. Staying organized begins with Desktop folder setup and then mail, with a Desktop folder structure demo. Scheduling overload links calendar and then mail, with `business-pulse`.